A property management company has an agent that sorts tenant repair requests every night. One morning no sorted list appears, and the developer cannot tell whether the job started and went wrong or never started. The proposed fix is a home-made table that logs each attempt.

Claude Managed Agents (beta) already keeps that history for deployments, the resources that run an agent on a cron schedule. Each trigger attempt, scheduled or manual, writes a `deployment_run` record whose ID starts with `drun_`. The record carries one of two things: the `session_id` of the session that was created, or an `error.type`. The developer lists the records with `GET /v1/deployment_runs?deployment_id=...` and the header `anthropic-beta: managed-agents-2026-04-01`. If last night's record has a `session_id`, that session is the place to investigate. If it has an `error.type`, that value names the failure.